**GitHub repository admins and the required Claude Approvals check**

The **Claude Approvals** check reports who has to approve a pull request, and it blocks a merge only where GitHub has it as a required check. A GitHub repository admin can stop requiring it in the repository's own branch rules. Separately, anyone who can bypass every rule that requires the check can merge past it. Both routes depend on GitHub settings and need no edit to the policy file.